**An employee logs in to Claude for Intune, it looks fine, then it bounces back with "Couldn't sign in with Microsoft. Something went wrong." Is that their phone or our setup?**

It depends on how often it happens. After a single occurrence, have the employee try again on a stable connection. When Claude for Intune returns to the sign-in screen with that message every time, the fix lies in your Microsoft Intune or Microsoft Entra configuration. There are two causes to check. The more frequent one is that no Intune app-protection policy applies to the employee. The less frequent one is that an Entra admin hasn't granted admin consent for the app. Look at both, because correcting one can expose the other.